Recording and captions are paid features of the Zoom Video SDK UI Toolkit, and they are configured in the same place as chat, users, settings, virtual background, view modes, theme customization and the audio and video options. That place is the `featuresOptions` structure, which the ui-toolkit skill of the partner-built Zoom plugin describes under feature configuration. Its minimal example enables video and audio:

```javascript
const config = {
  videoSDKJWT: "YOUR_JWT",
  sessionName: "test-session",
  userName: "User",
  featuresOptions: {
    video: { enable: true },
    audio: { enable: true }
  }
};
```